A payroll product keeps a config table recording which revision of its payslip instructions Claude should use. The column holds long timestamp-like strings such as `"1759178010641129"`, saved years of commits ago, and the developer is now leaving the beta interface.

Those strings are the epoch-microsecond versions that Agent Skills used under the `skills-2025-10-02` beta header. When migrating off it, store the version's `id` in their place, or use `latest`. A Skill reference in a Messages request accepts a version ID, `latest`, or, for Anthropic Skills, the catalog version.

This Python `container` value pins a custom Skill by version ID:

```python
container = {
    "skills": [
        {
            "type": "custom",
            "skill_id": "skill_01AbCdEfGhIjKlMnOpQrStUv",
            "version": "skver_01AbCdEfGhIjKlMnOpQrStUv",
        }
    ]
}
```

Pinning suits production, because `latest` picks up any new upload from the workspace immediately.